Remove Workspace From Service Account is the Claude API beta endpoint that removes a workspace from an organization's service account. Its method is `DELETE`, and its path takes two IDs, `{service_account_id}` and `{workspace_id}`:

```
DELETE /v1/organizations/service_accounts/{service_account_id}/workspaces/{workspace_id}
```

An OAuth access token with the `org:admin` scope is required, and Admin API keys are not accepted.